Staff at a travel-booking platform run test prompts and in-house tools on Claude, and the developer reorganizing client traffic isn't sure where those requests belong.

When a platform offers zero data retention (ZDR) to its end customers, meaning its clients, eligible and ineligible traffic each get their own place. The company's own usage goes in neither. It belongs in a third workspace, account, project or subscription, depending on the platform in use.

Plans to adopt Enterprise Frontier Safeguards change the answer. In that case the company puts its own usage in a separate organization, so that the traffic moves only once. The developer shouldn't create that organization straight away. A new organization might start without Legacy ZDR, so its setup should be planned with the Anthropic account team first.